**Q: Which supporting files come with cowork-plugin-customizer?**

The cowork-plugin-customizer skill, which customizes a plugin for an organization and sits in Anthropic's knowledge-work-plugins repository, lists three additional resources:

- `references/mcp-servers.md` covers the workflow for discovering MCP connectors, the mapping from tool categories to search keywords, and config file locations.
- `references/search-strategies.md` holds query patterns for knowledge MCPs (company-internal chat, document and email sources), used to find tool names and organization values.
- `examples/customized-mcp.json` is an example of a fully configured `.mcp.json`.

The search strategies file supports Phase 1, where Claude gathers context, and the MCP servers file supports Phase 4, where it connects tools.